Dana, a consultant, wrote one automation that sets company-wide plugin installation defaults and hopes to reuse it for three clients. The first is a Claude Enterprise organization without HIPAA readiness enabled. The second has a Claude Platform (Claude Console) organization. The third is on Claude Enterprise with HIPAA readiness turned on.

Only the first client can use it. The automation calls Update Plugin Marketplace, `POST /v1/organizations/plugin_marketplaces/{marketplace_id}`, which belongs to the Plugins API. That API is available solely to Claude Enterprise organizations. Claude Platform (Claude Console) organizations have no access to it, and neither do organizations with HIPAA readiness enabled.

For the eligible client, Dana needs an Admin API key with the `write:plugins` scope and the ID of one of the organization's own marketplaces. She sends `default_installation_preference` in the request body.